**Q: Beginner here! After an `invalid_grant` on refresh, is any fresh Sign in with Claude login enough to get things going again, or does it need something special?**

It needs offline access. That's the approval that lets your app keep its access, and a sign-in without it makes no connection (the lasting link between your app and the user's Claude account). So the recovery in Sign in with Claude (beta) is to treat the user as signed out and send them to sign in again with offline access. Afterward, store only the user's newest refresh token.

Check how your app stores tokens first. If each device keeps its own, let the user start the sign-in, because it ends the user's tokens on other devices.